A mistyped model name, a model that has been retired, a real model that your organization has no access to, and a request sent to an invalid endpoint all lead to one result on the Claude API. To tell which applies, check both the `model` value and the endpoint being called. The shared result is HTTP 404 with the error type `not_found_error`.